**One line that must appear and one that must not**

Passing the log check for a Claude Enterprise MCP tunnel behind a forward proxy takes a presence and an absence. Present: `relay authenticated` lines in the tunnel client's log, with your route names listed in them. Absent: any line containing `at capacity`. A log that shows your routes as authenticated but also holds an `at capacity` line does not pass, and neither does one whose authenticated lines lack your route names. These criteria are identical for Helm and Docker Compose. To see both at once, pipe the log into this filter:

```bash
grep -E "relay authenticated|at capacity"
```